An error that includes `Reached maximum number of turns` after a Claude Agent SDK loop is expected when the session hits its turn limit. The stream first delivers a result message with the `error_max_turns` subtype, and the exception follows. This is how a single-shot `query()` behaves after yielding an error result, in both SDK languages. TypeScript code handles it with `try`/`catch` around the loop, and Python code uses `try`/`except`.

```typescript
import { query } from "@anthropic-ai/claude-agent-sdk";

try {
  for await (const message of query({
    prompt: "Build a complete authentication system with todos",
    options: { maxTurns: 20 },
  })) {
    console.log(message.type);
  }
} catch (error) {
  console.log(`Session ended with an error: ${error}`);
}
```